The policy and legislation tracking exercise in Claude Academy's AI Fluency for Small Businesses course includes a verification step for AI research on regulations. On reviewing the AI's response, the learner identifies at least two claims that need checking against official sources. Government websites, regulatory bodies and industry associations are the examples of official sources that the course gives.